Integration tests for a job-board product create small bulk submissions all day, and the leftovers clutter the team's Workspace. A developer adds a teardown step that removes each one right after the test, but some submissions are still being processed at that moment.

In the Message Batches API, removal depends on the batch's state. A message batch can be deleted at any time after processing with this endpoint:

```
DELETE /v1/messages/batches/{batch_id}
```

An in-progress batch has to be canceled before it can be deleted. The teardown therefore checks the batch status first. A batch whose processing has ended is deleted directly. For a batch still running, the step cancels it and then deletes it. Cancellation might not take immediate effect, so the step should poll the status between the two calls instead of firing them back to back.